`artifactsClaudeEnabled`, set to `false`, stops artifacts from using Claude in third-party (3P) deployments of Claude Desktop. It became relevant with v19.56994.1 (2026-12-22), which changed live artifacts so that a page no longer asks before it first uses Claude. The requests that a page makes count toward the organization's usage, and the app still limits how many it sends.